**Q: Our team doesn't use Claude Code. What's the manual route for fitting the Claude for commerce reference agents to our stack?**

The Claude Code plugin is optional. Adapting the open-source blueprint by hand takes three steps:

1. Implement the backend interface, the layer through which an agent reaches your systems, over your own services. The shopping agent and the merchant agent each have their own.
2. Use the configuration flags to switch off any systems you don't have.
3. Set your brand name, assistant name, and voice.

The backend guide in the repository (github.com/anthropics/commerce-agents) walks through identity and credentials, ordered flows, checkout hand-off, and products with options.